An integration that still targets a Claude 4-series model can ask for JSON in a fixed shape if its model ID is one of six. `claude-haiku-4-5-20251001` and `claude-sonnet-4-6` qualify, as do `claude-opus-4-5-20251101`, `claude-opus-4-6`, `claude-opus-4-7` and `claude-opus-4-8`. With any of these, the developer sends a JSON schema along with the request and the response follows it. Claude Platform calls this stable feature structured outputs.